**Monitoring**, one of four categories on the Claude Tag analytics page at `claude.ai/analytics/claude-tag`, refers to Claude reading the Slack channels it belongs to. It isn't billed, and the page marks it that way. Reading a channel draws nothing from the organization's usage balance, whether or not anyone tags Claude. Billing does apply if Claude goes on to start a working session on its own, which is counted under the Proactive category.